Nadia is naming a new pottery shop. She wants to know whether her favourite web address is free, what it costs, what the registration rules are, and how much is left in her account.

The Porkbun MCP server, Porkbun's official plugin in the Claude marketplace, gives an AI assistant lookup and account tools for such questions. They include:

- `ping`
- `check_domain`
- `get_registration_requirements`
- `get_pricing`
- `list_marketplace`
- `list_domains`
- `get_domain`
- `get_balance`
- `get_api_settings`

Going by their names, `check_domain` fits Nadia's question about the address, `get_pricing` the cost, `get_registration_requirements` the rules, and `get_balance` her account. The server exposes the Porkbun v3 API as native tools, so her assistant calls these directly. `list_domains` and `get_domain` concern domains, `list_marketplace` concerns the marketplace, and `get_api_settings` concerns API settings.